**Token provider + Idira SWA: still need `ANTHROPIC_IDENTITY_TOKEN_FILE`?**

No. That variable belongs to the file-based setup, where spiffe-helper writes the JWT-SVID (the short-lived identity token from Idira Secure Workload Access, or SWA) to a file. When you give the Anthropic SDK a token provider, a function that fetches the JWT-SVID from the SWA Agent, four variables point the SDK at your Workload Identity Federation rule:

- `ANTHROPIC_FEDERATION_RULE_ID`
- `ANTHROPIC_ORGANIZATION_ID`
- `ANTHROPIC_SERVICE_ACCOUNT_ID`
- `ANTHROPIC_WORKSPACE_ID`

These replace the five-variable list that the spiffe-helper setup uses. Separately, the SPIFFE client library needs `SPIFFE_ENDPOINT_SOCKET` so that it can find the SWA Agent's socket.